At a freight-tracking startup, a platform engineer is writing an onboarding note for new administrators. A colleague told him to link to the place where the team records its security sign-offs, calling it "Security posture". He opened a page, saw a different heading, and assumed he had clicked the wrong thing.

He was in the right place. In claude.ai, the **Security posture** item sits under **Organization settings**, and it opens a page headed **Security Center**. The two names refer to the same page, at https://claude.ai/admin-settings/security-center.

His note should give both names: select **Security posture** under **Organization settings**, then expect the heading **Security Center**. The second name also shows up in the page's own controls and messages, such as **Turn off Security Center** and **Security Center is off**. Readers of the note will see the page only if their role gives them access to it.